**Compatibility guide: mixing old and new MCP clients and servers around SEP-1699**

SEP-1699, created on 2025-10-22, changed a rule of the Model Context Protocol (MCP) Streamable HTTP transport. Previously a server was not allowed to close a connection while computing a result, which left it maintaining potentially long-running connections unless the client disconnected. Under the proposal, the server may disconnect at will after it has sent the client an event ID on the server-sent events (SSE) stream. Here "new" means an implementation that follows SEP-1699, and "old" means one that predates it.

| Pairing | What SEP-1699 says | Condition |
| - | - | - |
| New client, old server | No changes and no backward incompatibility | None |
| Old client, new server | No backward incompatibility | The client already implements proper SSE resuming logic |

**If you maintain a client and are updating it,** old servers are not an obstacle. That pairing involves no changes.

**If you maintain a server and want to start disconnecting early,** the question to ask is whether the old clients that connect to it resume SSE streams properly. The proposal's reasoning has two parts. An old client should interpret an at-will disconnect the same as a network failure, which leads it to attempt a reconnection. The `retry` field, which the server uses to indicate how long to wait before reconnecting, is part of the SSE standard. For a client without proper resuming logic, the proposal makes no compatibility claim.

**If you need the rules in force today,** read the current MCP specification and its changelog. SEP-1699 is Final and does not reflect later protocol changes.